**Lecture notes: a repository skill's path decides whether it is announced**

Claude Managed Agents (beta, header `managed-agents-2026-04-01`) accepts skills, reusable directories of instructions for an agent, from uploads and from GitHub repositories mounted on a cloud-sandbox session. The content format is identical in both cases: a `SKILL.md` written for an uploaded custom skill is valid in a repository. What a repository adds is a rule about location.

At session start the platform looks for one pattern, `.claude/skills/<skill-name>/SKILL.md`, measured from the repository root and exactly one directory deep. Several skills can sit next to each other under that rule. A repository might hold `code-review/SKILL.md` and `release-process/SKILL.md` under `.claude/skills`, with the second also carrying `scripts/run_checks.sh`.

Three near misses break the pattern. `.claude/skills/SKILL.md` lacks a directory for the skill. `.claude/skills/tools/code-review/SKILL.md` inserts a grouping level and ends up too deep. `skills/code-review/SKILL.md` drops the `.claude` parent. None is discovered when the session starts.

A fourth case is intermediate. A `.claude/skills` directory inside a package subdirectory, or elsewhere below the root, is left out of the announcement at session start. Its skills may still surface later, when the agent reads files under that subtree. A skill that the agent should know about from the beginning belongs at the root.

Paths also keep same-named skills apart. Repository skills are offered alongside those attached in the agent's `skills` array (`Skills` in C# and Go). Suppose an agent on `claude-opus-5-6` has an attached `code-review` skill and mounts two repositories that each define one. All three stay available, each with its own path. The repository copies arrive without a review step, so every mounted repository has to be a trusted one.